How long will a cyclist wait for a bike-repair diagnosis, and how many tokens will it take? The developer of a repair-shop chat assistant wants both numbers for every spending level Claude offers, from one script.

An effort sweep provides them. Effort sets how many tokens Claude spends on a response, and Anthropic's Python sweep times one call per level:

```python
client = anthropic.Anthropic()
prompt = "My chain skips under load. What should I check?"

for effort in ("low", "medium", "high", "xhigh", "max"):
    started = time.monotonic()
    response = client.messages.create(
        model="claude-opus-5-6",
        max_tokens=16000,
        output_config={"effort": effort},
        messages=[{"role": "user", "content": prompt}],
    )
    seconds = time.monotonic() - started
    details = response.usage.output_tokens_details
    thinking = details.thinking_tokens if details else 0
    output = response.usage.output_tokens
    print(f"{effort}: {output} output, {thinking} thinking, {seconds:.1f}s")
```

The clock is read with `time.monotonic()` before each request and subtracted afterward. Each printed line gives output tokens, thinking tokens and seconds. Levels differ by model, so any unsupported one comes out of the tuple.